**Replacing string matching in an error handler**

An interior-design app detects missing mood-board files by searching the raw response text for the words "not found." The developer wants something sturdier.

Errors from the Files API on Claude Platform arrive as structured JSON:

```json
{
  "type": "error",
  "error": {
    "type": "not_found_error",
    "message": "File `file_011CNha8iCJcU1wXNR6q4V8w` not found."
  },
  "request_id": "req_011CQFYcrRp7mCHLDsAYT8Qt"
}
```

The top-level `type` is `"error"`. The nested `error` object holds its own `type` and a readable `message`, and `request_id` sits beside it at the top level. For a missing file, the handler can check for HTTP status 404 and the nested type `not_found_error`, then log `message` and `request_id`.

That same 404 has two possible meanings: the `file_id` doesn't exist, or the caller has no access to it. The app therefore shouldn't tell users that the file was definitely deleted.